A security architect at a bank is designing an agent that follows links from reported scam emails. She asks where in the system it makes sense to judge whether a destination is safe.

Outtake's answer was the moment of contact. As of Anthropic's July 22, 2026 article, Outtake was scoring the level of trust at the exact point where its Recon Agent, an autonomous cyber investigator built on Claude, reaches out to the internet. The team was implementing a checkpoint that evaluates whatever the agent is about to touch, with three questions: "Is this page an impersonation? Is it malware? Is it trying to prompt-inject the agent right now?" Prompt injection means content crafted to hijack the agent that reads it.

The article suggests this checkpoint may be the armor agents need on an increasingly adversarial internet, and it offers that as a possibility.